**Question:** Porting a Claude chat service to C#, with a PHP version planned later. Searching the SDK for `prefix_mismatch_behavior` isn't the right spelling, is it?

**Answer:** The casing changes by language. This thinking block binding setting is written `PrefixMismatchBehavior` in C# and Go, and `prefixMismatchBehavior` in Java and PHP. So your C# port uses the form with a capital P, and the PHP version uses the lowercase p.

Setting it to `"drop_block"` tells the API to drop thinking blocks that no longer match their history, which happens when you keep recent turns after threshold compaction (beta) swaps that history for a summary. Send the `thinking-binding-controls-2026-08-01` beta header with it. On Claude Sonnet 5.5 and Claude Haiku 5.5 it works only with `thinking: {"type": "adaptive"}`; otherwise remove the blocks yourself on those models.